Saved permission rules at Malik's company still mention `Task` and `KillShell`. His new settings screen marks them as unknown tools, although the rules keep working. He wants to display the current names next to the old ones.

The TypeScript Agent SDK's `LEGACY_TOOL_NAME_ALIASES` constant, typed `Readonly<Record<string, string>>`, holds earlier tool names that permission rules, hook matchers, and the `tools` and `disallowedTools` options still accept. Each key is an earlier name and its value is the current one. `Task` maps to `Agent`, and both `KillShell` and `KillBash` map to `TaskStop`. The constant is alpha and requires Agent SDK v0.3.301 or later.

```typescript
import { LEGACY_TOOL_NAME_ALIASES } from "@anthropic-ai/claude-agent-sdk";

function currentName(name: string): string {
  return Object.hasOwn(LEGACY_TOOL_NAME_ALIASES, name)
    ? LEGACY_TOOL_NAME_ALIASES[name]
    : name;
}

currentName("Task"); // "Agent"
currentName("KillBash"); // "TaskStop"
```